**Code review: a cleanup script for Claude Tag Bundle Domains**

The script below calls Delete Bundle Domain, a beta Claude API method that removes a Bundle Domain (an entry under a Claude Tag Bundle that allows or blocks requests).

```bash
status=$(curl -s -o body.json -w '%{http_code}' \
    https://api.anthropic.com/v1/organizations/claude_tag/bundles/$BUNDLE_ID/domains/$DOMAIN_ID \
    -X DELETE \
    -H 'anthropic-version: 2026-10-21' \
    -H 'anthropic-beta: experimental-claude-tag-2026-10-21' \
    -H "Authorization: Bearer $ANTHROPIC_API_KEY")

if [ "$status" = "400" ]; then
  echo "read-only, skipping"
fi
```

**The request is fine.** The URL, the `-X DELETE` flag and the bearer token are correct. The method treats `anthropic-version` (a string) and `anthropic-beta` (an array of AnthropicBeta values) as optional headers, and the values `2026-10-21` and `experimental-claude-tag-2026-10-21` match Anthropic's curl example.

**The 400 branch assumes too much.** A read-only Bundle Domain does produce HTTP 400, with the code `domain_read_only`. The codes `bundle_attachment_not_supported` and `bundle_on_call` also arrive with status 400, so the script would mislabel them. The specific code sits in `error.details.error_code` of the response body, and the test should read it:

```bash
code=$(jq -r '.error.details.error_code' body.json)
if [ "$code" = "domain_read_only" ]; then
  echo "read-only, skipping"
elif [ "$status" != "200" ]; then
  echo "delete failed: $status $code"
  exit 1
fi
```

**Other failures were silent.** The first version ignored every status except 400. This method has its own 403 and 409 codes, and it can return the general Claude API HTTP errors too. The revised `elif` branch reports all of them and stops the script.